**Q: Why does a termination review care about overtime classification at all? I'm looking at the termination-review skill in Anthropic's employment-legal plugin.**

The skill's misclassification warning gives the reason. It says a misclassified employee who is terminated has a ready-made claim under the FLSA (Fair Labor Standards Act) and state wage law, with liquidated damages and attorneys' fees. In California there is also PAGA (Private Attorneys General Act) exposure. The warning adds that the separation agreement may not be able to release this cleanly.

According to the skill, a terminated plaintiff with unpaid-overtime exposure is the most litigated wage-and-hour fact pattern in the states with high exempt salary thresholds. Its default list of those states is CA, NY, WA, CO and AK.